No extra cost per task is the ceiling that applies to latency changes for a Claude API application when a developer leaves without saying otherwise. Two statements replace it: a named per-task cost limit, or a request for speed at any price. A remark such as "keep it under fifty dollars" is neither of these. `/claude-api latency-optimize` reads that sum as the measurement budget, which pays for timing runs and does not license a more expensive application.